**We run several Claude models in production, Claude Mythos 5.1 among them. How do I find out which ones are still active and how long each will stay around?**

Use the Claude Platform "Model deprecations" page at https://platform.claude.com/docs/en/about-claude/model-deprecations. Anthropic lists the lifecycle status and retirement commitments for every Claude model there, so you can check your whole fleet in one place.

Claude Mythos 5.1 shows what those two items look like. Its status is Active (verification required), and its retirement commitment is "not sooner than September 1, 2027", which sets an earliest possible date, not a scheduled shutdown. The model was released on September 1, 2026. Claude Mythos 5.2 is the current Mythos model, and a migration guide describes what changes when you move from Claude Mythos 5.1 to it.